**We're a small outfit, so I end up doing purchasing and also the weekly plant numbers. Would Claude for Manufacturing be any use for either of those?**

Both are among the processes Anthropic lists for the plugin. On the purchasing side, a buyer sourcing from another supplier can have Claude prepare the request for quotes and then compare the bids that come back.

For the plant numbers, a plant manager can have Claude compile production data into a single report. That report shows output against target, equipment downtime, and what the downtime and the missed output cost. The skills in Claude for Manufacturing are built to end with a user's review, so you look over the work in either case.